# How to register the redirect URI for Claude Code in the terminal

Follow these steps if you manage Claude Code from the Enterprise Admin Console and your developers sign in through your identity provider to a gateway or an Amazon Bedrock proxy, or use in-app Workforce Identity sign-in. An Amazon Bedrock proxy is a server entered as the **Bedrock base URL**, other than Amazon Bedrock's own endpoints.

1. At your identity provider, open the application that you registered for the same sign-in in Claude Desktop.
2. Leave the Claude Desktop URI in place. It doesn't work for the terminal, so the application needs both URIs.
3. Add the terminal's URI.

For Microsoft Entra ID, add this under **Mobile and desktop applications**:

```
http://127.0.0.1/gateway-sign-in/callback
```

Should the portal refuse the address, add it in the app manifest as a redirect URI for a public client (mobile and desktop).

For a provider that also matches the port, such as Okta, add this, with your **Redirect port** in place of `53180`:

```
http://127.0.0.1:53180/gateway-sign-in/callback
```

If your **Redirect host** is `localhost`, write `localhost` instead of `127.0.0.1`.

**When to do it.** If the sign-in flow isn't `broker`, finish before developers use these versions:

- **Claude Code 2.1.336 or later, with identity provider sign-in to an Amazon Bedrock proxy.** Without the URI, developers signed in to your organization can't sign in to the proxy, and each prompt is refused with a message that begins `You are not signed in to your organization's gateway`. Once the URI is registered, developers run `/login`.
- **Claude Code 2.1.345 or later, with in-app Workforce Identity sign-in.** Without the URI, `/login` ends on the identity provider's error page, and developers signed in to your organization can't send prompts.